**`updated_at` on the list endpoint versus the retrieve endpoint**

On the Claude Compliance API's list endpoint for local sessions, `updated_at` (the time of the last retained inference call) is a lower bound. It can momentarily lag the true last activity for a session that is still active at a page boundary or at the upper end of a `created_at` window. Retrieving the session, or its messages, reflects the exact latest retained call. The exception is a session with `truncated` set to true (over 100,000 inference calls), where `updated_at` remains a lower bound.